Running the generator with `--defaultNumberType integer` had caused an error in the Model Context Protocol's JSON schema: minimum, maximum and default were described as integers only, even though the TypeScript definition gives them the type `number`. Specification revision 2026-07-28 of MCP fixed this, so `schema.json` came to reflect `number` for those three fields and matched the TypeScript definition.